**Reference card: from union value to concrete event in the Anthropic Go SDK (Managed Agents)**

Events streamed from a Claude Managed Agents session (the `client.Beta.Sessions.Events` API) reach Go code as a union value that can stand for any event kind. Calling `AsAny()` on that value and switching on its type gives access to the fields of the specific event. In the fragment below, `current` is the value from `stream.Current()` and `events` is the label on the enclosing `for stream.Next()` loop.

```go
switch event := current.AsAny().(type) {
case anthropic.BetaManagedAgentsAgentMessageEvent:
    for _, block := range event.Content {
        fmt.Print(block.Text)
    }
case anthropic.BetaManagedAgentsAgentToolUseEvent:
    fmt.Printf("\n[Using tool: %s]\n", event.Name)
case anthropic.BetaManagedAgentsSessionErrorEvent:
    fmt.Printf("\n[Error: %s]\n", event.Error.Message)
case anthropic.BetaManagedAgentsSessionStatusTerminatedEvent:
    break events
}
```

**`anthropic.BetaManagedAgentsAgentMessageEvent`** carries what the agent wrote. The words sit in `event.Content`, a collection of blocks, so printing the reply means ranging over it and reading `block.Text` from each block.

**`anthropic.BetaManagedAgentsAgentToolUseEvent`** reports that the agent is using a tool. The field to read for the tool's name is `event.Name`.

**`anthropic.BetaManagedAgentsSessionErrorEvent`** holds a description of the error in `event.Error.Message`. Work can stay open after this event, so the case logs the message and lets the loop go on reading.

**`anthropic.BetaManagedAgentsSessionStatusTerminatedEvent`** tells the loop to exit. Of the four types on this card, it is the only one whose case ends the loop.

A complete loop has one more exit that the fragment omits: `anthropic.BetaManagedAgentsSessionStatusIdleEvent`, when its `event.StopReason.Type` is anything other than `requires_action`.